N-G is the highest-risk motif for asparagine deamidation and D-G the highest for aspartate isomerisation (iso-Asp formation), according to Anthropic's guidance on de novo binder designs. The deamidation ranking runs NG ≫ NS > NT/NN, with N-H also on the list, and the reaction is fastest in exposed, flexible loops. Isomerisation follows that exposure logic too and adds D-S, D-T and D-D, although only D-G and D-S, the two commonest, are counted by the bundled script. These rules belong to the developability reference of the Binder Gauntlet skill in the anthropics/life-sciences repository.